# First build versus later builds: a side-by-side comparison

A release pipeline on the Plugins API (Claude Enterprise organizations only; not Claude Console or HIPAA-readiness organizations) treats a new plugin's first build differently from the ones that follow. The table assumes the plugin is pinned after the first build, which means `served_version_id` was set through the API so that uploads no longer reach members automatically. A pin is permanent.

| | First build | Each later build |
| --- | --- | --- |
| Preparation | Find a marketplace ID with `GET /v1/organizations/plugin_marketplaces?owner_type=organization&source=manual` | Record the current `latest_version_id` |
| Upload | `POST /v1/organizations/plugins`, with `marketplace_id` (omit it for the library marketplace) | `POST /v1/organizations/plugins/{plugin_id}/versions` |
| Served on upload? | Yes | No, only stored |
| ID to keep | `latest_version_id` in the response | The new version's ID, including when it is not promoted |
| Acceptable scan leads to | Pinning | Promotion |
| Other scan result | Resolve it before pinning | No promotion in this run |

An acceptable scan is the same in both columns: `content_scan` is `null` (the version was not scanned), or it is `completed` with an assessment of `pass` or `warn`.

The polling routine is shared too. Fetch `GET /v1/organizations/plugins/{plugin_id}/versions/{version}`. When `content_scan` is not `null`, fetch it again every 30 seconds until `content_scan.status` leaves `processing`. Expect about 1–2 minutes for most scans, and cap the loop yourself, since the API has no time limit. A 15-minute cap allows roughly 30 reads.

The "served on upload" row matters when content scanning is on. An upload that becomes the served version is withheld from members until its scan reads `completed` with `pass` or `warn`.

In either column, a `5xx` or a lost response to an upload calls for checking what happened before sending it again.